**Q: I'm new to all this. If I connect Claude to Fastmail, what sort of thing can I actually type, and does it touch my real data?**

You make ordinary requests in plain language, and yes, they run against your real Fastmail account. The connection is Fastmail's MCP server, MCP being an open standard for how AI clients talk to external data and tools. Fastmail gives three sample requests for when Claude is pointed at that server: "what's on my calendar tomorrow?", "draft a reply to Sarah's email about the Q3 budget", and "find my dentist's address in my contacts". Those examples span the calendar, email and contacts, and Fastmail says Claude will do them against the real account.